**How high can `max_tokens` go without streaming in the Anthropic Python SDK?**

*I want very long outputs from Claude and planned to put a huge `max_tokens` on an ordinary, non-streaming call in Python. Any catch?*

There is one. `max_tokens` caps how many tokens the response can contain, and the Anthropic Python SDK requires streaming once that value goes above about 21k. A non-streaming request has to stay below that mark, and `max_tokens=20000` is a value that fits. To ask for more, stream the response with `client.messages.stream`. Your stop-reason check then moves too: in a stream, the reason that generation ended arrives in the `message_delta` event, at `event.delta.stop_reason`.